Kofi, a cloud engineer, has logged in to AWS three times this afternoon. Each time, `aws` works in his terminal, and each time Claude Code runs it for him, the tool reports missing credentials.

His login is fine. Claude Code's Bash sandboxing runs Claude's shell commands in a sandbox that hides saved credentials by default, so commands such as `aws`, `gcloud`, `az`, and `vault` can report missing credentials while he is logged in. Logging in again doesn't help. On macOS, `gcloud` can fail with `gcloud failed to load` for the same reason.

The remedy depends on the tool. For `aws` and `vault`, Kofi adds the tool's location to `filesystem.allowRead` in his user settings, which lets any sandboxed command read it. For `gcloud` and `az`, he adds the commands he needs to `excludedCommands`, which runs them with his full access.